**I'm new to the Compliance API. My project delete fails saying the project "has chats attached to it". How do I get it deleted?**

That 409 comes from `DELETE /v1/compliance/apps/projects/{project_id}` when the target is a classic project (one whose `is_coordinated` is `false`) that still holds chats. Remove the chats first, then repeat the delete. The sequence is list, delete each chat, retry:

```http
GET /v1/compliance/apps/chats?user_ids[]={user_id}&project_ids[]={project_id}
DELETE /v1/compliance/apps/chats/{claude_chat_id}
DELETE /v1/compliance/apps/projects/{project_id}
```

Run the second call once for every chat the first call returns. The list call needs at least one user ID next to the project ID, and List organization users gives you those IDs.